The allowlist pattern of the MCP connector (the beta Messages API feature that connects Claude to remote Model Context Protocol servers) enables only chosen tools. In an `mcp_toolset`, `default_config` switches every tool off and `configs` switches named ones on:

```json
"tools": [
  {
    "type": "mcp_toolset",
    "mcp_server_name": "example-mcp",
    "default_config": {"enabled": false},
    "configs": {
      "tool1": {"enabled": true},
      "tool2": {"enabled": true}
    }
  }
]
```

This replaces `tool_configuration.allowed_tools: ["tool1", "tool2"]` from the deprecated `mcp-client-2025-04-04` version.